**Incident review: follow-up questions failed on expired uploads**

*System.* An example study-helper app built on the Anthropic PHP SDK (0.43.0 or later, no beta header) uploads lecture notes to the Claude Files API, stores each file's ID, and references it whenever a student asks a question.

*Symptom.* Questions asked right after an upload worked. Questions asked the next morning failed.

*Cause.* Uploads were made temporary with the shortest lifetime allowed:

```php
use Anthropic\Core\FileParam;

$notes = $client->files->upload(
    file: FileParam::fromString($content, 'lecture.txt', contentType: 'text/plain'),
    expiresInSeconds: 3600,
);
```

`expiresInSeconds` counts from the moment of upload, so each file expired an hour after it arrived. A message that references an expired file fails, and the morning requests all did that.

*First idea, rejected.* An engineer proposed lengthening the expiry on the existing files. An expiry cannot be changed after upload, so the notes were uploaded again and the stored IDs replaced with the new ones.

*Fix.* New uploads pass `expiresInSeconds: 2592000`, which is 30 days. The valid values are whole numbers from 3,600 (1 hour) to 7,776,000 (90 days). A second proposal of 120 days, or 10,368,000 seconds, was dropped because it exceeds the maximum.

*Correction to the internal wiki.* A page there described expiry as the point when notes are deleted. That line was removed, because Files API expiry is not a guaranteed-deletion control. The replacement tells developers to read File expiration at `https://platform.claude.com/docs/en/build-with-claude/files.md` before relying on expiry for data handling.